"What happens when domain experts can finally build", a Code with Claude session, was introduced with one person's record of building software. According to the session's description, a cognitive science professor used Claude Code to ship three production tools in six months. The description credits the professor with 20 years of research in expertise, decision-making and learning.